**What exactly does `inference_geo` show in the Claude cost report? I assumed it always repeats our workspace setting.**

The workspace setting is only the fallback. In results from the Claude API's legacy `GET /v1/organizations/cost_report` endpoint, `inference_geo` reports the inference geo used. It matches the `inference_geo` parameter of the requests when they set one, and otherwise it matches the workspace's `default_inference_geo`.

The possible values are `"global"`, `"us"` and `"not_available"`. You get `"not_available"` for models that don't support specifying `inference_geo`.

The field can also be empty: it is always `null` if the report isn't grouped by inference geo. Note that this endpoint's `group_by[]` options are `"description"` and `"workspace_id"`.